A fitness-watch company's engineer has swapped "don't nitpick" for "report every issue you find" in the prompt of a firmware reviewer that runs on Claude Opus 4.8. The reports are longer now. His manager asks whether they are better, and all he has is an impression.

Measurement answers it. For a code-review harness on Claude Opus 4.8, iterate on prompts against a subset of your evals or test cases to validate gains in recall or F1 score. Recall is the fraction of known bugs that the reviewer reports. F1 combines recall with precision, the fraction of reports that are real bugs.

He sets aside a portion of the team's test cases with known defects, scores the old prompt and the new one on that same portion, adjusts the wording, and scores again. The change ships once the recall or F1 gain shows up in the numbers.